How a privacy team runs its privacy impact assessments (PIAs) and its data subject access requests (DSARs) is something Anthropic's privacy-legal plugin learns during setup. Those two topics take up 1-2 minutes of the onboarding conversation that a user starts with `/privacy-legal:cold-start-interview`. In the claude-for-legal repository, that stretch of the interview is Part 3, named "House style".